A school's fundraising committee moved its auction date during a hallway conversation. Nobody wrote the change down. Days later, the AI agent that the committee shares drafted a reminder with the old date.

The gap here is shared context. The Claude Academy course Building Effective Human-Agent Teams describes a multiplayer agent as one that operates as itself and has its own identity and credentials, shared memory, and shared context. The context that the team shares is what keeps the agent current. The new auction date was only spoken, so it never became part of that context.

To fix it, the committee chair can write the new date where the team shares context with the agent. The course also offers a reflection question suited to the next meeting: "Which recent decision was made out loud and never written down?"